**Q: Claude Tag: which plans, which chat apps, and is it out of beta?**

The plans are Team and Enterprise. The chat app is Slack, which is where Claude Tag works today. It has not left beta; both plans get it as a beta feature.

For anyone who hasn't met it, Claude Tag is the feature that lets you tag @Claude into a conversation so that Claude picks up real work with your organization's tools and the surrounding context. If your organization is on Team or Enterprise and uses Slack, a Primary Owner or Owner can set it up after the Claude app is installed.